A researcher may know a molecule only by its name, only by its ChEMBL ID, or only by its structure in SMILES form, and any one of the three is enough for Claude to look it up in the ChEMBL database. The results cover the molecule's synonyms, whether it is approved, its ATC classifications, and its molecular properties. Claude performs this lookup with `compound_search`, a tool of the ChEMBL connector.